**Q: My mock server expects a PATCH or PUT when our code edits an RBAC group through the Anthropic Python SDK, but the test never matches. What is actually sent?**

The update is a POST. In the Anthropic Python SDK, three beta methods on `client.beta.organization.rbac_groups` address one RBAC (role-based access control) group at /v1/organizations/rbac_groups/{rbac_group_id}. Reading uses `retrieve(rbac_group_id)`, a GET. Changing uses `update(rbac_group_id, **params)`, a POST. Both return a `BetaRBACGroup`. Removal uses `delete(rbac_group_id)`, a DELETE, and its return type is different: `BetaDeletedRBACGroup`.

```python
groups = client.beta.organization.rbac_groups
group = groups.retrieve(rbac_group_id)          # GET
group = groups.update(rbac_group_id, **params)  # POST
deleted = groups.delete(rbac_group_id)          # DELETE
```